Two subscription contracts reach a retailer's commercial counsel on the same morning. One is a cheap scheduling app that could be swapped out easily, and the other is a costly platform that the company plans to build its operations on. He asks whether both deserve equal negotiating effort. The saas-msa-review skill, found in the commercial-legal plugin of Anthropic's claude-for-legal repository, tells Claude to calibrate on two factors: contract value and switching cost. Its example reads, "A $5K/year tool with easy alternatives gets a lighter touch than a $500K/year platform we'll build on top of." The skill describes SaaS deals as ones where dollars compound over renewals and switching cost grows every month. By that measure, the scheduling app gets the lighter review and the platform gets the firmer one.